One signal from an account says less than several that agree. When multiple signals all point the same way, together they are much stronger than any one of them, which is why clusters rank above isolated signals. That rule is one of four interpretation principles in signals-guide.md, the guide to reading Common Room signals that the Common Room plugin supplies with its account-research skill.